Snow reports and lift notices at a ski resort change every morning, but the concierge bot's guidelines and booking functions stay the same all season. The developer wants to swap in new reports without losing the saved work on the stable parts.

Prompt caching with explicit breakpoints in the Messages API handles this when `system` is a list of two text blocks, each with its own `cache_control`. The rarely changing instructions come first, and the RAG documents (the retrieved knowledge base text) come second. The documents are then cached independently, so updating them invalidates neither the tools cache nor the instructions cache.

This value is passed as `system` in a Python SDK `client.messages.create` call to `claude-opus-5-6`:

```python
system = [
    {
        "type": "text",
        "text": "...concierge guidelines",
        "cache_control": {"type": "ephemeral"},
    },
    {
        "type": "text",
        "text": "...today's snow reports and lift notices",
        "cache_control": {"type": "ephemeral"},
    },
]
```